An authentication timeout in the Zoom Meeting SDK for Windows is marked as critical in the Zoom plugin's troubleshooting checklist. Its symptoms are "Still waiting..." messages that keep printing, the line "ERROR: Authentication timeout after 30 seconds", and an `onAuthenticationReturn()` callback that never fires. The checklist states that 99% of the time the root cause is a missing Windows message loop and not a JWT token issue. The plugin belongs to Anthropic's knowledge-work-plugins repository.